**`file` and `github_repository` resources on self-hosted environments**

`file` and `github_repository` session resources are unavailable in Claude Managed Agents (beta) self-hosted sandboxes, where `memory_store` is the only supported type. Including either one in a session on a self-hosted environment gets the request rejected with a 400 error. The message speaks of `resources` generally and leaves the offending type unnamed:

```text
Environment env_... is a self-hosted environment. `resources` are not supported with self-hosted environments.
```